# Design note: missing and conflicting information

The skills in Anthropic's Claude for Manufacturing plugin, a reference implementation supplied without warranty, respond to imperfect data in three ways: deferring, disclosing or stopping.

## Deferring: `onboarding`

Setup asks a lot. The skill, started by phrases such as "Set us up" or "reconfigure", tests which systems are reachable, finds the folder that receives scheduled exports and confirms each file's purpose. It also pins down the shift pattern, the point where the production day starts, and the plant's vocabulary. A question that the user cannot answer does not halt the process. The unknown is deferred, and setup ends with a list of what is missing and which skills are limited as a result.

## Disclosing: the quoting chain's internal sheet

Hours for an operation may come from a current routing, closed-job actuals, the design or first principles. The internal sheet names the origin for every operation, gives the spread, and reports how far two sources disagree. Doubtful history gets a rule of its own: actuals that look like backflushed standards (booked hours that seem to echo the standard) are flagged and never outrank the design. This disclosure is for the plant alone, since hours, ranges and basis labels never reach the customer's quote.

## Disclosing and stopping: `supplier-quote-request`

When this skill builds the package for suppliers, it reports exactly what a complete package needed that it could not find. A part with exactly one qualified supplier is called out loudly. One conflict halts the work outright: a drawing revision in the library that disagrees with the ERP, the plant's business system. The skill also heads off mismatched replies by mandating the shape of bids, with unit price at each quantity, tooling priced separately and lead time split.